**Q: I keep sitting down with Claude Design and figuring out what I want as I type. Is there a better way to start?**

Nate Parrott, the Anthropic product designer who built Claude Design, advises doing the thinking before you prompt. In his July 24, 2026 article, he says the best and most efficient way to get output that matches your vision is to tell Claude what you need up front, and he spends a lot of time writing prompts before he designs. Sometimes he dictates them with the voice button in Claude Design. At other times he types them in his phone's Notes app from the couch, or records a voice note on a walk and pastes in the transcript later. Whatever the method, he suggests working out what you want away from the computer.